A hobbyist programmer wants to write an add-on that reacts when Claude finishes answering and draws something on screen. Before starting, he would like to read a small working example and know which file to open.

The next-steps plugin in the anthropics/claude-plugins-community repository is such an example. It is a function-hooks plugin, meaning its behavior is attached to named hooks, and those hooks live in `hooks/register.tsx`. It uses three:

- `turn.complete` forks the session to ask for likely next prompts.
- `ui.render`, on `AbovePrompt`, draws the suggestions as buttons.
- `turn.start` hides the suggestions.

Together, the hooks cover one cycle: suggestions are produced after a turn, shown above the input box, and hidden when the next turn starts. He should read the file soon, because the repository is deprecated and will be archived and then deleted.